**Claude Haiku 5.5: launch platforms and computer use**

Claude Haiku 5.5 launched on October 7, 2026 on five platforms: the Claude API, Claude in Amazon Bedrock, Claude Platform on AWS, Claude Models on Google Cloud (Google managed), and Claude in Microsoft Foundry. The model answers a request containing the computer use version `computer_20250124` with a 400 error. The replacement depends on where the request goes:

| Platform | Use |
|---|---|
| Claude API | `computer_toolset_20260801` toolset |
| Google Cloud | `computer_toolset_20260801` toolset |
| Amazon Bedrock | `computer_20251124` |